`workspace_user` is the role that every service account already holds in the default workspace, through an implicit membership that exists without the account being added. Calling the Claude API's beta endpoint `POST /v1/organizations/workspaces/{workspace_id}/service_accounts` with the default workspace's ID adds the service account explicitly and assigns it the role chosen in the `workspace_role` body parameter.